# Briefing: IND requirements and clinical hold risk in the clinical-trial-protocol skill

**Subject.** The clinical-trial-protocol skill, part of Anthropic's anthropics/healthcare GitHub repository, includes a step on the investigational new drug application (IND) that applies to all of its drug and biologic pathways.

**Difference from devices.** For devices, the skill separates significant-risk studies, which need FDA IDE approval and IRB approval, from non-significant-risk (NSR) studies, which need IRB approval only. It recognizes no such exemption for drugs or biologics: all investigational ones require an IND. That IND must be submitted before Phase 1 clinical trials are initiated, and a 30-day FDA review period precedes the start of the study.

**Hold risk.** Claude is directed to assess six clinical hold risk factors per 21 CFR 312.42:

| Factor | Question | Rating |
|---|---|---|
| Novel mechanism of action | Is precedent for the mechanism limited? | High if yes |
| Safety signals | Are there preclinical toxicology concerns? | High if unresolved |
| Toxicology data | Do animal studies support the proposed dose and duration? | High if inadequate |
| CMC | Are there manufacturing, stability or quality issues? | High if present |
| Population | Are patients vulnerable, pediatric or critically ill? | Moderate-High |
| Study design | Is dose escalation unsafe or monitoring inadequate? | High if unsafe |

**Deliverables.** Four items get documented: an IND submission strategy that covers Type A/B/C meeting needs, a plan for mitigating clinical hold risk, CFR citations including 21 CFR 312 for the IND, and compliance with three ICH guidelines, namely E6 for GCP, E9 for statistics and E10 for the control group.

**Caveat.** Protocols that the skill generates do not substitute for professional biostatistician review, FDA Pre-Submission meetings or legal review.